**Critical-path removals with `rm` and `rmdir`**

A critical-path removal is an `rm` or `rmdir` command whose target Claude Code recognizes as a critical path, such as `rm -rf ~`. In the Claude Agent SDK, no allow rule approves a recognized removal of this kind. The permission mode determines whether Claude Code asks about it or denies it. Whenever one does reach the `canUseTool` callback, the app has to allow or deny that removal there.